**A chat user returns after a ten-minute break**

Ten idle minutes are longer than a Claude message thread lasts, since these server-held conversations on the Messages API (beta header `message-threads-2026-08-12`) expire 5 minutes after their last request. The app's next continue request then fails with a 404. To carry on, the app sends every message so far plus the new one, with `"thread": {"type": "create"}`, and continues from the response `id` that comes back. Expiry is only one possible cause of this 404, and the API doesn't say which cause applied. Its `error_code` is `thread_not_found`.